A user who wants to pick up a cart in a fresh conversation, transfer it to another agent, or let a colleague work on it needs some way to refer to that cart. Model Context Protocol (MCP) sessions supply none: state held in a session has no identifier, so other chats cannot reach it. SEP-2567 (created 2026-03-11) points to this lack of addressability as a weakness of sessions. Its answer is an explicit state handle, a server-issued identifier such as `basket_id` that can be passed along in all three situations.